**Questions Java developers ask about Claude Managed Agents calls**

The answers below apply to the Anthropic Java SDK, where Managed Agents lives under `client.beta()`.

*My compiler cannot find `EventSendParams`. Which package is it in?*
Import it from `com.anthropic.models.beta.sessions.events`. The same package holds `BetaManagedAgentsUserMessageEventParams`, the other class required for sending a user message to a session.

```java
import com.anthropic.models.beta.sessions.events.BetaManagedAgentsUserMessageEventParams;
import com.anthropic.models.beta.sessions.events.EventSendParams;
```

*If I connect to a session's stream late, do earlier events show up on it?*
They do not. The SSE (server-sent events) stream of a session begins at the moment it is opened and delivers only the events that happen afterwards. For that reason the recommended order, called stream-first, is to open the stream with `client.beta().sessions().events().streamStreaming(session.id())` and send the user message second.

*How can I see every version of an agent and when each was updated?*
List the versions by agent ID and loop over `autoPager()`. Each item has a `version()` method and an `updatedAt()` method.

```java
for (var version : client.beta().agents().versions().list(agent.id()).autoPager()) {
    System.out.println("Version " + version.version() + ": " + version.updatedAt());
}
```

*What does it take to archive an agent?*
A single call, `client.beta().agents().archive(agent.id())`, with the agent ID as its argument.

*Why does `archivedAt()` need an extra method call after it?*
On the object that `archive` returns, `archivedAt()` yields an optional value and not the bare one. `orElseThrow()` is one way to get at the contents:

```java
var archived = client.beta().agents().archive(agent.id());
System.out.println("Archived at: " + archived.archivedAt().orElseThrow());
```